**We tuned our effort setting carefully on an older Claude model. Can I reuse that level on Claude Opus 5.6 and expect the same amount of thinking?**

Don't count on it. The name of an effort level doesn't correspond to a fixed quantity of thinking across models, so your earlier tuning may not transfer to Claude Opus 5.6.

Treat it as a fresh experiment. Set `output_config.effort` to `medium` as your starting point, which is also the default on Claude Opus 5.6. Then run several levels against tasks from your own application and compare three things: the quality of the results, the cost, and the latency. Choose the level from those measurements.